**Review comments on a draft runbook for Access Transparency**

A platform team circulated a runbook on Access Transparency, the feature that writes an `anthropic_access` event to the Compliance API Activity Feed when an Anthropic employee views covered content. Five sentences drew corrections.

> "Each safety classifier pass produces an `anthropic_access` event."

Remove this. These events stand for human access. Model serving, safety classifiers and abuse-detection pipelines are normal operation and emit none, and Anthropic's automated safety systems work in a secured pipeline without interactive human access. Do mention `cmek_preserve`, a preservation record, which is the only event that automated processing can initiate.

> "Use `anthropic_access` events to see our admins' changes."

That is the wrong event type. Our API calls, admin actions and Compliance API reads appear under the standard Activity Feed event types.

> "To pause the feature, switch it off in the Claude Console."

No such step exists. Access Transparency can't be turned off in the Claude Console or through the API. It is offered to eligible customers, so send eligibility questions to the contract terms or our Anthropic account representative.

> "If one workspace has it, they all do."

Add the condition. All workspaces are covered when Anthropic enables the feature for the organization. When it is on for only some workspaces, the rest get no records.

> "Every event ever recorded is in the transparency log."

This overstates it. The transparency log is in beta, and the commitment applies to each event recorded after our log is created. Describe the log as an append-only, signed record that makes events tamper-evident and that we can verify independently of Anthropic's serving systems.